Take a workload that sends one million input tokens and generates one million output tokens. At $5 plus $25, Claude Opus 5 charges $30 USD for it. At $8 plus $40, Claude Fable 5.2 charges $48 USD. Prompt cache reads reverse the comparison: a million of them cost $0.50 USD on Claude Opus 5 and only $0.20 USD on Claude Fable 5.2. Cache reads are the one category of the three where `claude-fable-5-2` is the cheaper model.